The test for a multimodel pairing, meaning two Claude models combined as executor and advisor or as orchestrator and workers, is a comparison of curves. A single model gives a range of score-against-spend results as its effort changes, and the pairing is worth building only when it beats that entire curve. Winning against one effort setting is not enough. Run the comparison on your own workload with two baselines: the same model at lower effort, and the next model down working alone.